**`ANTHROPIC_ORGANIZATION_ID` and `ANTHROPIC_FEDERATION_RULE_ID`**

`ANTHROPIC_ORGANIZATION_ID` carries your organization ID, and `ANTHROPIC_FEDERATION_RULE_ID` carries the ID of a Workload Identity Federation rule, which starts with `fdrl_`. Both belong to the programmatic-access Docker Compose install of MCP tunnels, a research preview on Claude Platform. The setup component, the container that provisions the tunnel's credentials, reads them from the shell environment. Record the two values before deploying, and export them ahead of `docker compose run --rm setup`.

```bash
export ANTHROPIC_FEDERATION_RULE_ID=fdrl_...
export ANTHROPIC_ORGANIZATION_ID=00000000-0000-0000-0000-000000000000
```